When a page was published and how fresh its underlying data is are separate questions, so the header answers both. One timestamp, labeled "Updated", gives this run's publish time, and the other, labeled "data as of", marks the newest input behind the figures. If the run fell back and nothing was published, the first label becomes "Generated", giving *Generated [timestamp] · data as of [timestamp]*. This two-clock header is required on live dashboards from the Claude for Manufacturing plugin.